Nadia looks after shared tools for a marketing agency. She tries to move staff to a newer build of a Plugin that adds a skill, gets HTTP 409, and cannot find any clash in what the API lists.

The clash is with something the API doesn't show. When a Plugin is in the organization's library marketplace, the Update Plugin endpoint of the Claude Plugins API (`POST /v1/organizations/plugins/{plugin_id}`) refuses a version other than the one currently served if it would add a skill with the name of an organization skill that the Plugins API does not list. The response is a 409 with `error_code` `skill_name_taken`, and `details.skill_name` gives the conflicting name, so Nadia can see which skill in the new version collides.

A successful call pins the served version, which cannot currently be undone. The Plugins API is available only to Claude Enterprise organizations without HIPAA readiness enabled.